A session status of `idle` in Claude Managed Agents means the agent has finished its current task and is awaiting input. The status covers three situations. The agent may be waiting for a `user.message` before it continues. It may be blocked until a `user.custom_tool_result` or `user.tool_confirmation` arrives. Or it may be paused because the session budget cap was reached. The `stop_reason` attached carries more information about why the agent stopped working.